**Decision Guide: Is This Event a SUSAR?**

Protocols drafted by the clinical-trial-protocol skill, part of Anthropic's healthcare plugin in anthropics/healthcare, define a SUSAR (Suspected Unexpected Serious Adverse Reaction) as an adverse event that is unexpected, related and serious. A SUSAR requires expedited FDA/IRB reporting. Three questions follow from that definition.

**1. Is the event serious?** It is a serious adverse event (SAE) if it meets any one criterion: death, a life-threatening event, new or prolonged hospitalization, persistent or significant disability, a congenital anomaly or birth defect, or an important medical event requiring intervention. The skill cites 21 CFR 312.32 for drugs and 21 CFR 812.3(s) for devices. Planned protocol hospitalizations, elective procedures and social admissions do not qualify.

**2. Is it related to the study intervention?** The investigator rates each event on a 5-point attribution scale and documents the rationale.

- Not Related: clearly explained by other causes.
- Unlikely: doubtfully related, with alternatives more likely.
- Possible: a reasonable temporal relationship, though other factors are possible.
- Probable: likely related, with alternatives less likely.
- Definite: a clear temporal relationship, a known pattern and no other explanation.

An uncertain investigator uses "Possible" or "Probable." For reporting, Possible, Probable and Definite count as related, while Not Related and Unlikely count as unrelated.

**3. Is it unexpected?** An expected event is listed in the Investigator's Brochure, the device labeling/IFU, Protocol Section 3.3 or FDA-approved labeling. An event is unexpected if it is not listed, or if it shows greater severity, greater frequency or a different body system than listed.

Three "yes" answers identify a SUSAR. The skill's reporting rule on attribution points the same way: unexpected related SAEs require expedited FDA reporting. The skill's protocols are preliminary and are not medical, legal or regulatory advice.